Reconnection logic for a Zoom RTMS client, if it is needed, has a designated spot in the Zoom plugin's RTMS lifecycle guide in anthropics/knowledge-work-plugins. Handling the stop webhooks (`meeting.rtms_stopped`, `webinar.rtms_stopped`, `session.rtms_stopped`) is one part of the guide's session-end step; the other part watches the signaling socket itself. That second part is a listener for the signaling WebSocket's `close` event, which supplies a code and a reason. It is registered with this line:

```javascript
signalingWs.on('close', (code, reason) => {
```